**Q: Suppose a request gets through the tunnel's authentication. Can it then run any tool on my MCP server?**

That case is what OAuth on the server is for. An MCP tunnel on Claude Platform (research preview) protects requests with three independent layers. Outer mTLS with IP validation keeps unauthorized clients from reaching the tunnel, and inner TLS blocks payload inspection in transit. The third layer, OAuth on each MCP server, addresses your scenario: traffic already authenticated to the tunnel making unauthorized use of MCP tools. Configuring OAuth is your organization's responsibility, and it applies per server, so set it up on every MCP server that you expose through the tunnel.